**Strange one: my PHP script streams from the Claude API, the text sometimes stops partway, and nothing gets thrown. Other times I see a bare `\RuntimeException`. What's happening?**

Both symptoms fit a connection lost in mid-stream. Anthropic's PHP SDK doesn't report that case through `APIException`. You get either the underlying HTTP client's exception or no exception whatsoever.

With Guzzle 7 as the HTTP client, a connection reset raises PHP's built-in `\RuntimeException`, so catch that around your streaming loop. The silent case happens when the server closes the connection partway through: the stream just ends, with no error. To detect it, record whether a `message_stop` event arrived while you read the stream. If the loop finishes without one, treat the response as cut off.